A custom skill is a skill that a user creates to extend Claude with specialized knowledge and workflows. Its content can be specific to an organization or to one person's work style. Custom skills range widely in size: the simplest hold a few lines of instructions, and the most complex are multi-file packages that include executable code. Skills require code execution to be enabled and are available on the Free, Pro, Max, Ultra, Team, and Enterprise plans.